**Field guide: five Claude models, from highest price to lowest**

Capacity does not separate these models. Claude Fable 5.2, Claude Opus 5.6, Claude Sonnet 5.6, Claude Haiku 5.5 and the legacy Claude Opus 4.8 all have a 1M-token context window and a 128K-token output limit on the synchronous Messages API. They differ in price, thinking mode, default effort and knowledge cutoff. Prices below are base input / output rates per million tokens.

**Claude Fable 5.2** costs $8 / $40. Thinking is "Adaptive (always on)", effort defaults to `high`, and the cutoff is Jun 2026. Cache reads cost 2.5% of base input price.

**Claude Opus 4.8** costs $5 / $25, more than the Opus model that is now current. Thinking is "Adaptive", effort defaults to `high`, and the cutoff is Jan 2026. Cache reads cost 10% of base input price.

**Claude Opus 5.6** costs $4 / $20. Thinking is "Adaptive (always on)", effort defaults to `medium`, and the cutoff is Oct 2026. Cache reads cost 5% of base input price.

**Claude Sonnet 5.6** costs $2 / $10. It matches Claude Opus 5.6 on thinking, default effort, cutoff and the 5% cache-read rate.

**Claude Haiku 5.5** is priced from $0.10 / $0.50. Thinking is "Adaptive", effort defaults to `medium`, and the cutoff is Jun 2026.

**Terms used above.** Adaptive thinking lets the model decide how much to think, steered by effort; earlier models had extended thinking, a manual mode set with `budget_tokens`. Default effort is the effort parameter's default on the Claude API. The cutoff is the reliable knowledge cutoff, the date through which a model's knowledge is most extensive and reliable. A cache read is input served from the prompt cache.